How far ahead should a small machine shop plan its posts? The owner has a trade show about two months away and is unsure whether to map out the whole stretch now.

In the social-content-engine skill of Anthropic's Small Business plugin, the content calendar's horizon, meaning how far into the future it plans, defaults to 30 days. The skill extends it to 60 or 90 days only when the owner has a dated reason, and it names a seasonal push, a launch and a trade show as examples. The shop's trade show is such a reason, so a longer horizon fits here. An owner with nothing dated on the books, who simply wants posts planned, stays on the 30-day default.